**A results file that grew too heavy to open**

The browser crawls when the developer of a spreadsheet-cleanup agent on the Claude API opens a results file that holds every conversation and every tool output in full. The cause is multiplication: inlined content repeats by cases x reps x rounds, where reps are repeated attempts at a case, and the page balloons. A custom results page for an eval hillclimb, built in addition to `report.html`, keeps transcripts, tool results and large artifacts as links. Inline space goes only to the artifact that the grade depends on, which here could be the cleaned table that the grader scored. That allowance stops at the test split: an artifact from a held-out case is never embedded, and the page links to its file.